What score counts as good enough? A wedding-toast writer built on the Claude API is moving to a newer model to cut costs, and its developer intends to decide after seeing how the candidates compare with the old setup's average.

An eval-driven cost search fixes this number, the quality floor, before round 1 and writes down the rationale. The baseline's best repeat is one example of a floor: run the current configuration several times and register its top score. The floor is never the baseline mean read after the fact. In one measured migration the floor was registered above the baseline mean, because a single-repeat score at or just under that mean is as likely to be below baseline as at it. Such a reading is not admissible evidence that the cheaper configuration matches the old one.